Some IAM actions on Claude Platform on AWS apply to the account as a whole, so pairing them with a workspace ARN such as `arn:aws:aws-external-anthropic:*:*:workspace/*` does nothing. Listing workspaces is one of these account-scoped operations. To let a principal do it, write a separate Allow statement with `"Resource": "*"` that holds `aws-external-anthropic:ListWorkspaces`. That statement can also carry the required STS action `sts:TagGetWebIdentityToken`:

```json
{
  "Effect": "Allow",
  "Action": ["aws-external-anthropic:ListWorkspaces", "sts:TagGetWebIdentityToken"],
  "Resource": "*"
}
```